**Escaping `@` in `ant` stdin bodies**

`\\@` is how a JSON stdin body writes a literal leading `@` for Anthropic's `ant` CLI for the Claude API. The escape exists because of `@file` references: a string in the body that starts with `@` is replaced by the contents of the local file it names. If a body can hold text you don't control, escape the leading `@` in its strings, or `ant` sends the named file.

```json
{"system": "@./prompt.txt"}
{"system": "\\@./prompt.txt"}
```

The first body sends the contents of `prompt.txt`; the second sends the text literally.